To see which organization settings changed, and what their values were, list activities with `GET /v1/compliance/activities` in the Claude Compliance API and read each settings-change record entry by entry. Every changed setting appears as its own item, identified by a `type` string. For toggles like `claude_meetings_enabled` and `artifact_connectors_enabled`, code should accept `true`, `false`, null or a missing field in both `previous_value` and `current_value`. These items sit in the `updates` array of a `ClaudeOrganizationSettingsUpdated` activity.

```json
{
  "type": "artifact_connectors_enabled",
  "current_value": false,
  "previous_value": null
}
```